After a dance-school scheduling app changed how it reaches Claude, its founder went looking for the charges among his native AWS services, where the Amazon Bedrock costs used to be. He also saw a unit name on the pricing information that he had never budgeted in.

The app now uses Claude Platform on AWS, which Anthropic operates and which is billed through AWS Marketplace. AWS is still the invoicing party, but the channel changes from a native AWS service to AWS Marketplace, so that is where he manages the subscription and billing. The unit is the Claude Consumption Unit: pricing for Claude Platform on AWS includes Claude Consumption Unit rates, which Anthropic's Claude Platform on AWS pricing covers. One warning applies to his move: negotiated discounts and AWS Marketplace private offers don't transfer automatically from Bedrock, so he arranges terms with his Anthropic account representative.